**Identifiers copied from a test app won't match in production**

Picture a team that signs in to its test OAuth app with Claude, then copies the resulting account rows into the production database. On the first production sign-in, none of the stored identifiers match. Sign in with Claude (beta) gives every OAuth app its own identifier for a given person, and it stays constant only across sign-ins to that single app. The identifier in question is the ID token's `sub` claim, so test values of `sub` can't locate users of the production app.